**Q: Need to switch off subagent progress summaries, but `agentProgressSummaries: true` is hardcoded in our app. Any override?**

Yes. Set this variable:

```
CLAUDE_CODE_DISABLE_AGENT_PROGRESS_SUMMARIES=1
```

With the value `1`, the Claude Agent SDK for TypeScript turns off subagent progress summaries even when `agentProgressSummaries` is `true`, so the variable wins over the option and your code can stay as it is. The variable was listed among the changes of version 0.3.323, with a note that it had been available since 0.3.318. An app on 0.3.318 or later can therefore use it, and there is no need to reach 0.3.323 first.